`match stop_reason.type` sorts idle events in a Python SDK loop that follows Claude Managed Agents (beta) workflow runs, which execute agent-written multi-agent programs. Here `open_runs` holds the runs that haven't ended. `end_turn` exits only when it is empty, and `requires_action` reads on. Anything else, such as `budget_reached`, `retries_exhausted` or `refusal`, is printed before the loop breaks, and your own code has to handle it. Termination has a branch of its own.

```python
for event in stream:
    match event.type:
        case "session.status_idle":
            stop_reason = event.stop_reason
            match stop_reason.type:
                case "end_turn":
                    if not open_runs:
                        break
                case "requires_action":
                    pass
                case _:
                    print(f"Session idle: {stop_reason.type}")
                    break
        case "session.status_terminated":
            break
```